**First time building a webhook receiver, so go easy. My Flask route verifies the Managed Agents signature fine. What are the steps after that?**

Three steps remain. First, switch on `data.type` to see which event arrived. Second, fetch the resource using the ID field named for it, such as `data.session_id`, since Claude Managed Agents payloads contain only the event type and IDs. Third, return any 2xx status to acknowledge the delivery.

With the Python SDK, inside your route:

```python
event = client.beta.webhooks.unwrap(
    request.get_data(as_text=True),
    headers=dict(request.headers),
)
data = event.data
match data.type:
    case "session.status_idled":
        session = client.beta.sessions.retrieve(data.session_id)
        notify_user(session)  # your own function
return "", 204
```

Avoid `data.id`, which is deprecated. Retries repeat the same top-level `event.id`, so add a check that skips IDs you have already handled.